**Why a cloud provider session opens in Manual mode**

Suppose an interactive Claude Code session on Amazon Bedrock opens in Manual mode and asks before most edits and commands. If the model is Claude Haiku 5.5 and Claude Code is older than v2.1.293, or the model is Opus 4.6 or Sonnet 4.6 and the version is below v2.1.328, update Claude Code. The same minimums hold on Google Cloud's Agent Platform, Microsoft Foundry, and signed-in Claude apps gateway sessions. These are the version floors for auto mode, which those platforms offer by default with Opus 4.6 or later, Sonnet 4.6 or later, Haiku 5.5, and the Fable models.